**HTTP hooks in Claude Code**

HTTP hooks are a kind of Claude Code hook that was added in version 2.1.63 on February 28, 2026. An HTTP hook can send a POST request with a JSON body to a URL and receive JSON in return. This exchange takes the place of running a shell command, so the hook's logic is reached over HTTP instead of being executed in a shell.